An engineer at a streaming video company tries to repoint one of Claude's stored secrets from the old analytics host to the new one. The call fails with `409`, and he wonders whether the secret now sits half moved.

His update went through the Claude Tag API, which is in beta and available to Claude Enterprise organizations only. It targeted a credential in a Bundle, the object holding Claude's repositories, plugins and credentials. The refusal code was `credential_already_exists`: a different credential of the Bundle already has the `allowed_hosts` and `path_prefixes` that he asked for.

After such a refused update, the credential that he was editing keeps its old hosts and paths, so it still covers the old analytics host. His script shouldn't record the move as done. The conflicting credential's ID is in `error.details.credential_id`, and he should read that credential before changing it.